**A colleague sent me `sudo apt install qemu-system-x86 ovmf virtiofsd` to get Claude Cowork working after a .deb install. My machine is arm64, though. Same command?**

No, your colleague's list is the x64 one. When Claude Desktop on Linux (beta) was installed directly from the .deb file on arm64, Claude Cowork's virtualization needs `qemu-system-arm qemu-efi-aarch64 virtiofsd` instead:

```
sudo apt install qemu-system-arm qemu-efi-aarch64 virtiofsd
```

Only `virtiofsd` appears in both sets. On arm64, `qemu-system-arm` and `qemu-efi-aarch64` take the place of `qemu-system-x86` and `ovmf`. Installing Claude with `apt install` from Anthropic's repository pulls in QEMU and its supporting packages automatically. Virtualization is optional with unified Claude, where tasks run in the cloud; it is needed only for Claude to run commands on your computer.